**Q: My understanding is that once Claude calls tools from its own code, Anthropic's sandbox executes my functions and my app just waits for the final answer. Right?**

No, your application still executes the tools. Under programmatic tool calling (PTC) on the Claude API, Claude's code runs in the code execution environment, but when that code calls one of your tools, the API returns a response with the stop reason `tool_use`. Your client then runs the function and sends back the result.

The Claude Cookbook PTC tutorial of November 24, 2025 showed this with `claude-sonnet-4-6`: the response carrying eight `get_expenses` calls stopped with `tool_use`, and the Python loop ran each one locally, using a `tool_functions` lookup from tool name to function:

```python
result = tool_functions[tool_name](**tool_input)
```

The loop then returned the outputs as `tool_result` blocks.